A community choir's Go app has Claude email singers about rehearsals, and the director wants to clear each recipient first. The developer needs the exact shape of the function where that check will live.

In the Claude API Go SDK's tool runner (beta), a tool's code is a handler, passed as the third argument of `toolrunner.NewBetaToolFromJSONSchema`, after the name and description. The tool's schema is generated from the tags on the input struct.

```go
type SendEmailInput struct {
    To string `json:"to" jsonschema:"required"`
}

sendEmailTool, err := toolrunner.NewBetaToolFromJSONSchema("send_email", "Send an email",
    func(ctx context.Context, input SendEmailInput) (anthropic.BetaToolResultBlockParamContentUnion, error) {
        if !approved(input.To) {
            return anthropic.BetaToolResultBlockParamContentUnion{}, fmt.Errorf("denied by the user: %s", input.To)
        }
        if err := sendEmail(input.To); err != nil {
            return anthropic.BetaToolResultBlockParamContentUnion{}, err
        }
        return anthropic.BetaToolResultBlockParamContentUnion{
            OfText: &anthropic.BetaTextBlockParam{Text: "sent to " + input.To},
        }, nil
    },
)
```

`approved` and `sendEmail` are the app's own functions. `approved` must be safe to call in parallel, as handlers for one turn run concurrently.